**Q: One running Claude conversation needs to become two. Does the SDK give me more than one way to seed the second message thread?**

It gives you two. The SDK helper for message threads (a beta of the Claude Messages API, header `message-threads-2026-08-12`, that keeps a conversation on the server for a short time) has `thread.fork()` and `thread.params`.

`thread.fork()` is the exact duplicate: conversation, fields, and request options carry over as they stand. `thread.params` holds the helper's fields and full conversation, which you can edit and then pass to the method that creates a helper.

Take the params route when you want to cut `messages` back and drop later turns. Also take it when you change `system` or `tools` on a model with preserved thinking, because a fork keeps the thinking blocks and you need to leave them out.